**Q: I'm setting up the ip-legal plugin from Anthropic's claude-for-legal repo. What does the onboarding ask after it finds out who I am?**

It asks which IP subject matters you work in. The plugin's cold-start-interview skill, which learns your practice and writes your practice profile, tells Claude to ask this practice-mix question right after the role question (lawyer, registered patent agent, or non-lawyer) and before anything else. It comes that early because the answer branches the rest of the interview. A trademark-only practice is not asked about patent filing strategy, and a patent-only practice is not asked for a brand watch list. An IP generalist gets the full interview, while a specialist gets a 3-minute one.